A stuck pod is what to look for when stopping an old beta MCP tunnel install in Claude Enterprise stalls on Kubernetes and the 330-second wait runs out. List pods with `kubectl -n mcp-tunnel get pods`, then retry. The shutdown itself drops the deployment to zero replicas and waits for the gateway pods to be deleted, and Argo CD users disable automated sync beforehand. With the default install name, the two commands are these:

```bash
kubectl -n mcp-tunnel scale deployment/mcp-tunnel --replicas=0
kubectl -n mcp-tunnel wait --for=delete pod --timeout=330s \
  -l app.kubernetes.io/instance=mcp-tunnel,app.kubernetes.io/component=gateway
```